Before upgrading a Messages API integration to Claude API version `2026-10-21`, a developer should check what the `assistant` messages in its requests contain. One block type causes a 400 error in that version when it sits directly inside an `assistant` message. That type is the `document` block.